**Three usage lines on the same day**

Seeing both the older Chat and Cowork lines and a third line for the same date in a Claude Team organization's reports is expected. Counting follows the individual member, and what matters is whether that member had access to the new unified Claude experience when they did the work. That experience joins chat and Cowork in one conversation. Usage from a member without access at that time is filed under Chat or Cowork, while usage from a member with access goes to Chat and Cowork unified.